The month-end-prep skill in Anthropic's Small Business plugin gives Claude a direct rule for missing data: "Never invent a number." When one of the systems feeding the close cannot be read, Claude is to name that system as unavailable, and the close packet, the document produced at the end of the close, is to say so. The rule is among those that stay fixed however many systems are connected.